A scheduled deployment is what to use when Managed Agents sessions must start on a schedule in a setup run by the Anthropic Terraform provider (`anthropics/anthropic`). Sessions aren't resources there, and the other way to start one is to pass Terraform outputs, such as the agent's `id` and the `environment_id`, to the SDK's method for creating a session. For scheduled starts, the deployment takes the place of that output-based route.